**Who does what in a customer-held EFS setup**

Four parties take part when an end customer keeps their own encryption key and bucket under Enterprise Frontier Safeguards (EFS) on Claude Models on Google Cloud (Google managed). EFS, in beta and called Preview by Google Cloud, normally stores retained prompts and responses in the platform's bucket. The platform is the company that serves Claude, and end customers are its customers.

**The platform** starts by asking its Anthropic account team for the full steps. It later attaches the key and bucket to the end customer's user profile (the record that identifies the customer on each request) through the data controls API, a beta API. Updating these settings takes the access token of a user or service account with the admin role in the platform's Anthropic organization.

**The end customer** proves ownership of the Google Cloud project that holds the key or bucket. Their Safety Cases, the records raised when automated review finds possible misuse, are delivered to their own bucket.

**Anthropic** approves the end customer. Ownership proof and approval both come before the platform's call; an attempt to set the key or bucket earlier returns a 400 error.

**The Anthropic account team** sets up the projects that send this customer's Messages API requests. The project in which the platform saved its own bucket can't serve that purpose. A sending project must have no EFS bucket set, and no other organization can use it for EFS. When either condition is broken, requests might fail, or the customer's data might never arrive in their bucket. The account team is also the contact when data controls API calls return a 404 error.